**Claude Code asks me whether to enable Remote Control every single time I launch it. Can I make that stop?**

Accept it once. Remote Control has a one-time confirmation, and Claude Code repeats it only until you agree. When you run `claude remote-control` (server mode), it explains what the feature does and asks:

```text
Enable Remote Control? (y/n)
```

Typing `y` accepts and starts the server. Declining makes Claude Code exit without starting it, and the question returns on your next run of the command.

The `/remote-control` command inside a CLI session presents the confirmation as a dialog instead. Choosing **Enable Remote Control** accepts and connects. Choosing **Never mind** or pressing Esc leaves the session unconnected, and the dialog reappears the next time you run `/remote-control`.